**Q: Every morning I dig through my commits and tickets to write a standup note, and it's tedious. Can Anthropic's knowledge-work engineering plugin do that, and what happens if I haven't hooked up any tools?**

Yes, this is the job of the `/standup` command in the engineering plugin from anthropics/knowledge-work-plugins. It generates a standup update from recent activity such as commits, PRs (pull requests), tickets and chat, and it is invoked on its own:

```
/standup
```

With tools connected, the command pulls recent commits, PR activity and ticket updates itself. Without them it still works, but the input comes from the user, who describes what they worked on and gets it back formatted as a standup update.